Anyone adapting the BM25 keyword search from the Claude Cookbook's September 13, 2024 contextual retrieval guide should pass request parts straight to the Elasticsearch Python client rather than bundling them in `body=`. A search takes the index name, the query dict and the result count as separate arguments:

```python
response = self.es_client.search(
    index=self.index_name,
    query={
        "multi_match": {
            "query": query,
            "fields": ["content", "contextualized_content"],
        }
    },
    size=k,
)
```

Index setup runs only when `indices.exists(index=...)` returns false, and then `settings=` and `mappings=` go directly to `indices.create`. Both calls live in the `ElasticsearchBM25` class.